**Q: My understanding is that CLAUDE.md in the productivity plugin's memory setup isn't supposed to list everybody I work with, only the frequent ones. Have I got that right?**

Yes. In the memory-management skill of Anthropic's productivity plugin (anthropics/knowledge-work-plugins), `CLAUDE.md` serves as a "hot cache", a short working-memory file that is checked first. It holds the top ~30 people you interact with most, the ~30 most common acronyms and terms, your active projects (5–15 of them) and your preferences. The skill sets the goal for this file as covering 90% of daily decoding needs, where decoding means translating shorthand such as a nickname or acronym into what it refers to. Everyone and everything beyond that belongs in `memory/glossary.md`.